**Turning on Chat and Cowork unified**

Chat and Cowork unified, the setting for the unified Claude experience on Claude Enterprise, is turned on by Owners or Primary Owners in Organization settings > Capabilities. Doing so gives it to everyone on a built-in role. To limit access, first move the other members to a custom role that has it turned off, in Organization settings > Roles. Syncing role membership through SCIM allows members to be added in waves. On mobile, admins can't yet limit access to selected roles, but they can block mobile access through their identity provider.